A training coordinator at a hotel group is rebuilding the onboarding course for front desk staff. Her company has a Within workspace, and she wants to know whether Claude could be given tools to look up stored items there and reach their content, in addition to process descriptions.

The Within plugin in the Claude marketplace, which brings an organization's processes and operational knowledge into an AI assistant, lists four tools whose names refer to artifacts:

```
search_artifacts
search_artifact_text
get_artifact_content
get_artifact_details
```

Two of the four are search tools, `search_artifacts` and `search_artifact_text`. The other two are get tools, `get_artifact_content` and `get_artifact_details`. These artifact tools sit alongside the plugin's process tools, such as `search_processes`. The coordinator can add the plugin through the "Add to Claude" link on the Within listing.